Halfway through generating a long test suite, a mobile-app QA agent runs out of output room. The developer's instinct is to send the conversation back as it stands. The agent pairs a Claude Haiku 5.5 executor with a stronger advisor model through the beta advisor tool (`advisor-tool-2026-03-01`), and the response carries `stop_reason: "max_tokens"`.

Sending the cut-off assistant turn as the final message counts as a prefill, and Claude 4.6 and later models reject prefills. Two recoveries work:

1. Remove the truncated assistant turn from `messages` and retry with a higher `max_tokens`.
2. Only when that turn holds no `tool_use` block, keep it and add a new user message to continue the response.

For a Python loop that has just appended the turn, the first option starts like this:

```python
if response.stop_reason == "max_tokens":
    messages.pop()  # drop the truncated assistant turn, then retry with a higher max_tokens
```